"We'll give the database 100 GB and forget about it," says the founder of an audio mastering service while sizing a server. Her agent writes several uncompressed versions of each track as it works.

The plan misses how storage is laid out in a Docker Compose stack for self-hosted Claude Managed Agents. Every session has a volume for the agent's files. Those session volumes sit on the same disk as the database, and none has a size limit. Enough large audio files can fill the disk, and a full disk stops the database.

Her team has to watch that disk and free space when it runs low. `docker system df -v` shows how large each volume is. Running `docker volume prune --all` on the host is never an acceptable fix, since it deletes the files of live sessions that are between turns.